`gcloud storage ls` on the `slab/` folder confirms that Sealed Safety Data reaches a customer-owned Google Cloud Storage bucket under Enterprise Frontier Safeguards (EFS, in beta on Claude Platform). Send test requests to the workspace first. Then build the path from the `bucket_name` and `organization_id` in the command you used to apply the setup file:

```bash
gcloud storage ls gs://<bucket_name>/<organization_id>/safeguards-data/slab/
```

If it still stops with "One or more URLs matched no objects.", contact your Anthropic account team.